# Worked example: one `resources/list` exchange in MCP 2026-07-28

A Model Context Protocol (MCP) client that wants to know which resources a server has sends a `ListResourcesRequest`. In protocol version 2026-07-28 this JSON-RPC request has four members: `jsonrpc` set to `"2.0"`, an `id` of type `RequestId`, `method` set to `"resources/list"`, and `params` of type `PaginatedRequestParams`.

```json
{
  "jsonrpc": "2.0",
  "id": "list-resources-example",
  "method": "resources/list",
  "params": {
    "_meta": {
      "io.modelcontextprotocol/protocolVersion": "2026-07-28",
      "io.modelcontextprotocol/clientInfo": {
        "name": "ExampleClient",
        "version": "1.0.0"
      },
      "io.modelcontextprotocol/clientCapabilities": {}
    }
  }
}
```

Inside `params._meta`, the client states the protocol version, identifies itself as `ExampleClient` version `1.0.0`, and sends an empty capabilities object.

When the request succeeds, the server answers with a `ListResourcesResultResponse`. That envelope holds `jsonrpc`, an `id` and a `result`, and the `result` is a `ListResourcesResult`:

```json
{
  "jsonrpc": "2.0",
  "id": "list-resources-example",
  "result": {
    "resultType": "complete",
    "resources": [
      {
        "uri": "file:///project/src/main.rs",
        "name": "main.rs",
        "title": "Rust Software Application Main File",
        "description": "Primary application entry point",
        "mimeType": "text/x-rust",
        "icons": [
          {
            "src": "https://example.com/rust-file-icon.png",
            "mimeType": "image/png",
            "sizes": ["48x48"]
          }
        ]
      }
    ],
    "nextCursor": "eyJwYWdlIjogM30=",
    "ttlMs": 600000,
    "cacheScope": "private"
  }
}
```

The reply carries the same `id` value as the request. It lists a single resource, a Rust file at `file:///project/src/main.rs` with a 48x48 PNG icon. The `nextCursor` token signals that more results may be available. A `ttlMs` of 600000 milliseconds is ten minutes, the time for which the client SHOULD consider the list fresh. The `"private"` scope limits reuse of the cached list to the same authorization context.